A martial-arts coaching app makes all its Claude calls through `client.Messages` in C#. Its developer wants a declined technique question handed to a second model without another round trip from the app, and isn't sure where that setting belongs.

The feature is server-side refusal fallback, in which the API re-serves a refused request with a fallback model inside the same call. In the Anthropic C# SDK it is a beta, so the request moves to `client.Beta.Messages` and uses the `MessageCreateParams` from `Anthropic.Models.Beta.Messages`. Two properties go on it together:

```csharp
Fallbacks = new Default(),
Betas = ["server-side-fallback-2026-07-01"],
```

With `new Default()`, only refusal categories that have a recommended fallback are re-served. The developer should also confirm where the app runs: server-side fallbacks are documented only for the Claude API and Claude Models on Google Cloud (Anthropic managed).